`whiteboard:write` is a Zoom classic OAuth scope described as "Update or trash my whiteboard". The classic scopes reference of the partner-built Zoom plugin, in Anthropic's knowledge-work-plugins repository, associates it with two APIs: Create a new whiteboard and Delete a whiteboard. The description says "Update", but neither of the listed APIs has that word in its name.